# Three HTML comments for a distributed command, compared

A Claude Code slash command is a Markdown file, and it can carry HTML comments (text between `<!--` and `-->`). The marketplace guide in the command-development skill of the plugin-dev plugin, from anthropics/claude-plugins-official, recommends several such comments for commands meant for distribution. Three of them are compared here.

| Comment | What it records | Purpose |
|---|---|---|
| Naming decision | The chosen name and the alternatives considered | Documents the naming rationale |
| Version record | Command version, required plugin version, location of breaking-change notes, history | Supports version compatibility |
| Keywords | Search terms | Helps users discover the command |

The naming comment explains how a name balances discoverability, brevity and uniqueness, meaning a clear purpose, easy typing and unlikely conflicts. In the guide's illustration, `/deploy-app` wins. The name `/deploy` is rejected as too generic and likely to conflict, `/app-deploy` has a less intuitive ordering, and `/my-plugin-deploy` is too verbose.

The version comment marks breaking changes in its history and says where they are documented:

```markdown
<!--
COMMAND VERSION: 2.1.0

COMPATIBILITY:
- Requires plugin version: >= 2.0.0
- Breaking changes from v1.x documented in MIGRATION.md

VERSION HISTORY:
- v2.1.0: Added --new-feature flag
- v2.0.0: BREAKING: Changed argument order
- v1.0.0: Initial release
-->
```

The keywords comment is built around a single list of terms. According to the guide, these terms help users find the command when they search the marketplace for related functionality. Its example list is:

```markdown
<!--
KEYWORDS: security, code-review, quality, validation, audit
-->
```